**Will adding user profiles change what I pay for the Claude API?**

A colleague told me that once each customer has a profile, Anthropic starts billing them separately.

**Answer:** Profiles alone don't do that. A user profile is a record for one end customer (a person or company using Claude through your product) that lets Anthropic tell their requests apart from other traffic under your organization. On its own, it changes neither billing nor pricing.

Your colleague may be thinking of Linked billing, a Claude Platform feature where profiles do play a part. If you use Linked billing, the user profile is also how you identify which customer to bill. If you don't use it, creating profiles and sending their IDs leaves your billing and pricing as they were.